# Three patterns for multiple Claude Code sessions, compared

Running more than one Claude Code session can mean three different arrangements. They differ chiefly in who gets which checkout of the repository.

| Pattern | Fits | Checkouts |
| :- | :- | :- |
| Parallel sessions | Separate pieces of work at once | One per session |
| `/batch` | One large mechanical change over many files | One worktree per unit |
| Writer and reviewer | Independent review of new code | Shared |

**Parallel sessions.** Unrelated tasks need isolated checkouts, or their edits can collide. `claude -w feature-auth` opens a session in a new worktree, meaning a fresh git checkout. The desktop app offers this through its **Worktree** option, and every Anthropic-hosted cloud session has its own checkout already.

**`/batch`.** Here a single instruction is split for you:

```text
/batch migrate every handler to the v2 response helpers
```

The command breaks the change into 5 to 30 units and presents a plan for approval. Once you approve it, every unit gets a worktree and finishes by opening a PR or reporting its outcome.

**Writer and reviewer.** This pattern uses one checkout for both sessions. The first writes the code, for instance a rate limiter. The second examines `@src/middleware/rateLimiter.ts` with no view of how it came about, which is what makes it an independent reviewer. Its findings go back to the first session by pasting, or you can ask the reviewer to send them.